**Preparing a machine to deploy managed-agent sessions to Vercel Sandboxes**

Before any setup or deployment, check the versions: Node must be 20+ and the `ant` CLI must be 2.0 or later. `jq` has to be available as well, along with the Vercel CLI, installed by `npm i -g vercel`. Credentials come from a one-time `ant auth login`, or alternatively from an `ANTHROPIC_API_KEY` exported in the shell. With these in place, a machine meets the requirements of the claude-quickstarts Vercel self-hosted sandbox demo.